`/claude-api build-eval` is the claude-api skill workflow that builds an eval for a Claude-powered app: a set of input examples, a way to run the app on each input, and a way to grade each output. Its final step makes the eval durable, normally by committing it to the user's repository. The reason is reuse. An eval has value only when it can be run again on the next model, on next quarter's traffic, or after the next prompt rewrite.